"— pending assigned benchmark" is a marker in the pre-meeting skill of Claude for Financial Advisors. The skill warns that a portfolio platform's benchmark fields can return a plausible return for an asset-class index and not for the household's assigned benchmark. A benchmark return is presented as the household's only when the platform ties it to that household or account. A performance report stating the household's benchmark qualifies; a bare benchmark field returned for a position or an index does not. Otherwise Claude is to name what the return is measured against or use the marker.